**Finding uneven workloads and ownerless deadlines**

Workload distribution in a law school clinic can be read from four figures per student: overdue deadlines, deadlines in the next 7 days, deadlines in the next 14 days, and total active deadlines. The same four figures can be grouped by practice area. A separate check looks for active deadlines whose `owner_student` field, naming the responsible student, is missing, and flags them in a list of unassigned deadlines. All three views appear in the report produced by the `/deadlines` skill of the legal-clinic plugin, published in the repository anthropics/claude-for-legal.